The `/demand-draft` skill in Anthropic's litigation-legal plugin generates a one-page brief when a non-lawyer has not yet had a demand letter reviewed. The brief is for taking to an attorney. It covers the counterparty and dispute, the demand and deadline, tone posture, FRE 408 / settlement-communication status, privilege and admission risks flagged in the pre-draft gate, what could go wrong, and what to ask. For finding a lawyer, the skill points to a professional regulator's referral service: the state bar in the US, SRA/Bar Standards Board in England & Wales, or the Law Society in Scotland, Northern Ireland, Ireland, Canada and Australia.